Extending the Slack × Claude Managed Agents bridge in anthropics/claude-quickstarts means deciding whether a change belongs to the session or to the agent. Session behavior is adjusted in `src/agent.ts`. A change to the agent itself reaches Managed Agents as a new agent version, published when the `ant` CLI is run with no directory arguments as `ant apply --yes`. The agent definition that gets edited before that run is `agents/slack-assistant.md`.